**Handling a lost or stolen device enrolled for Remote Control**

Suppose a phone that was enrolled to steer Claude Code Remote Control sessions under Trusted Devices goes missing, and its owner can still sign in to Claude. The owner can handle this without an admin, in three steps: log out on every device, sign back in, and then check the **Trusted devices** section and delete the phone's entry if one remains. The control for the first step is in account settings at claude.ai/settings/account and is labeled **Log out of all devices**.